**Questions and answers: adapting the Claude Cookbook ticket classifier**

These answers concern the Python code in "Classification with Claude", a Claude Cookbook guide from May 19, 2024, which uses the model `claude-haiku-5-5` to sort insurance support tickets.

**What shape does the data take?**
The tickets live in two tab-separated files, `./data/train.tsv` and `./data/test.tsv`. Each is read into a pandas DataFrame and turned into a list of dictionaries keyed by `"text"` and `"label"`.

```python
df = pd.read_csv("./data/train.tsv", sep="\t")
rows = df.apply(lambda x: {"text": x["text"], "label": x["label"]}, axis=1).tolist()
```

**How should the categories be described to Claude?**
The simple classifier uses XML, with a `<category>` element holding a `<label>` and a `<content>` element for each category. The guide chooses XML because it makes the definitions easier for Claude to interpret, and it describes XML encoding as a general prompting strategy.

**How many requests should run at once during evaluation?**
That depends on your usage tier. The constant `MAXIMUM_CONCURRENT_REQUESTS` caps concurrent API requests because of rate limits. Be aware that the guide gives two values for it: the explanatory text says the default is 1, while the code sets 5. On a higher usage tier you can raise the value to finish sooner, and the rate limits documentation lists the limits for each tier.

**What happens to labels before they are scored?**
The guide's `evaluate` function strips whitespace from both the expected labels (`y_true`) and the predicted labels (`y_pred`). It then passes them to scikit-learn together with `labels`, the list of category names.

```python
y_true = [label.strip() for label in y_true]
y_pred = [label.strip() for label in y_pred]
report = classification_report(y_true, y_pred, labels=labels, zero_division=1)
cm = confusion_matrix(y_true, y_pred, labels=labels)
```